**My downloaded chart replaced a file I needed**

*Ouch. I pulled down a file Claude had created, saved it into my project folder under the name it came with, and my existing file of that name is gone. Rust SDK. Is this a bug?*

That is how the call behaves. In the Anthropic Rust SDK, this Files API line overwrites whatever is already at `path`:

```rust
client.files().download(file_id).await?.save_to(path).await?;
```

Because you passed the file's own name as the destination, the write landed on the existing file that shared it. The fix is to decide on `path` yourself and never reuse the downloaded file's name. Pick a location in your own code where a replacement does no harm, and hand that to `save_to`.